Requirements can be ranked by how much a launch depends on them. At the top are the non-negotiable ones without which the feature is not viable (Must have). Next are important items that launch does not hinge on and that come as high-priority fast follows (Should have), then those wanted if time permits, whose removal causes no delay (Could have). Last are items explicitly out of scope that a future version may revisit (Won't have, this time). The write-spec skill of Anthropic's product-management plugin presents this ranking as the MoSCoW framework.